Rosa manages operations at an online furniture shop, and her developer has built a Python agent that works through customer tickets. Before she approves a larger rollout, she wants real figures on what shrinking the conversation along the way does to token use.

The feature in question is automatic context compaction in the Anthropic Python SDK (0.74.1 or later), turned on with the `compaction_control` parameter. It replaces the history with a summary once token usage passes a configurable threshold. A Claude Cookbook run published November 24, 2025 gave these numbers for five support tickets: 26 turns, 2 compactions, 82,171 input tokens, 4,275 output tokens and 86,446 tokens in total. The baseline without compaction used 208,838 total tokens.

These figures come from one demo workflow. On Opus 4.6, Anthropic recommends server-side compaction, which needs no SDK-level configuration.